A Claude Code user who wants to design binders, screen molecules and proteins, or predict structures can find a plugin for those three tasks in the Claude plugin marketplace on claude.com. According to its marketplace listing, the plugin lets that work be done with Boltz from Claude Code. The plugin itself is named Boltz, and its page is at https://claude.com/marketplace/plugins/boltz.